**Can’t reach**, followed by your computer's name, is a notice above the message box that can appear when Claude Science (beta) is unable to run code on your own computer. Check that the computer is awake, online, and has the Claude desktop app open. A VPN or firewall may also be blocking the connection. After checking, select **Try again**.